**Timeline of an expiring file: Claude Files API with the Anthropic PHP SDK**

An expiring file is one uploaded with `expiresInSeconds`. The stages below assume SDK 0.43.0 or later and `$client->files` called with no beta header.

**At upload.** This is the only moment when the lifetime is chosen. `expiresInSeconds` takes a whole number from 3,600 to 7,776,000, which spans 1 hour to 90 days, and counting begins with the upload. Here the lifetime is 86,400 seconds, or one day:

```php
use Anthropic\Core\FileParam;

$temporary = $client->files->upload(
    file: FileParam::fromString($content, 'report.txt', contentType: 'text/plain'),
    expiresInSeconds: 86400,
);
echo $temporary->expiresAt?->format(DATE_ATOM), "\n";
```

**In the response.** The `expiresAt` property holds the expiry time, and the last line formats it with `DATE_ATOM`. A file without an expiry would have `null` there, which the nullsafe `?->` handles. Requests that send the older `files-api-2025-04-14` beta header differ: the field comes back to them only when an expiry has been set.

**During the lifetime.** Messages can reference the file by its ID, `$temporary->id`. The deadline stays fixed, since the expiry cannot be changed once the file is uploaded.

**After the deadline.** A Messages API request that references the expired file fails, so a saved ID is no longer usable in a message.

**Outside what the timeline guarantees.** Passing the deadline does not amount to guaranteed deletion. Before building data handling on top of `expiresInSeconds`, read the "File expiration" topic in the Files API documentation.